TurboTax federal tax explanations, once Intuit powered them with Claude, earned better marks from customers. Intuit saw an increase in customer ratings on helpfulness, measured against previous experiences that weren't powered by Claude. Anthropic's Intuit case study reports this result and lists it among the headline outcomes of the integration into Intuit's AI financial assistant.